Dev builds a live scoreboard and asks Claude Code to watch the WebSocket feed from his staging server. His permissions include an ask rule on every Bash command and an allow on Monitor, so he is surprised to get a prompt before the watch begins.

The prompt comes from a change in Claude Code 2.1.319 (November 6, 2026), which made Monitor's WebSocket watch follow a rule that applies to every Bash command. There are two cases:

- With a deny rule on every Bash command, the watch is refused.
- With an ask rule on every Bash command, the prompt appears. An allow on Monitor, bypass mode or auto mode no longer skips it.

Dev's rule is the ask kind, so he approves the prompt to start the watch. Switching to bypass mode or auto mode would not remove it.